After finishing an Anthropic survey on her lunch break, a dental hygienist assumes that the only thing recorded was the text she typed into the answer boxes. A colleague asks whether the time she took it was logged too.

The Supplemental Anthropic Interviewer Privacy Policy answers this. When someone participates in Anthropic research studies, surveys, or interviews, Anthropic collects four things:

- the responses the person provides
- any associated survey or study metadata
- associated account data
- metadata about the participation, such as timestamps and session identifiers

The collective name for these is "Study Participation Data". Her typed answers are therefore one part of it, and timestamps fall under the fourth category. Wherever the policy describes using or disclosing Study Participation Data, the term means all four categories.